`GET /v1/compliance/activities`, the Activity Feed endpoint (Access Transparency events included), is one of the few Compliance API endpoints that work for a linked Claude Console organization with Enterprise Frontier Safeguards while its Claude Enterprise parent has the Compliance API off. The full working set is:

```
GET /v1/compliance/activities               Activity Feed
/v1/compliance/transparency_log/            Transparency log (endpoints under it)
/v1/compliance/review/cases                 Safety Cases (endpoints under it)
/v1/compliance/review/notices               Safety Notices (endpoints under it)
GET /v1/compliance/review/items/{item_id}   Flagged messages
```

Each of these needs a credential restricted to the linked organization.